A DevOps engineer gets a message from a new hire: the deployment setup command began writing files before he understood what it would do, and he saw no way to back out.

The command-development skill in Anthropic's plugin-dev plugin covers this in its user-experience guidance for interactive Claude Code slash commands, the kind that ask questions through the AskUserQuestion tool. It lists five practices: tell the user what to expect, explain the purpose, suggest recommended options as defaults, let the user cancel or restart, and summarize before executing so that actions are confirmed.

The engineer can add an opening explanation and end with a confirmation such as the one in the skill's incremental setup pattern, which follows a display of the complete configuration:

```markdown
Question: "Is this configuration correct?"
Options:
  - Yes (Save and apply)
  - No (Start over)
  - Modify (Edit specific settings)
```